**Is my everyday work login fine for trying out Continue with Claude?** It's on our Enterprise plan, the same email already has an account in our product, and I'm signed in there all day.

**Answer:** All three details work against you. Testing sign-up from your connector (part of the signing in with Claude beta) requires:

* A Claude account that can add connectors, preferably on a Free, Pro, Max or Ultra plan. With Team or Enterprise, the test might be blocked, or it might add the connector for the whole organization.
* An email address that has no account in your product yet, so that the test creates a new one.
* A browser that isn't logged in to your product.